A graduate student has a research agent working in a notebook and wants to run it as a service, first on her laptop and later somewhere her lab can reach it. Anthropic's claude-cookbooks repository on GitHub covers this in its `claude_agent_sdk/hosting/` directory, which deploys the Claude Agent SDK research agent from the notebook `00_The_one_liner_research_agent.ipynb` through three tiers. Each tier has its own subdirectory:

```
docker/              ← Tier 1: local Docker / docker-compose
modal/               ← Tier 2: Modal Sandbox
kubernetes/          ← Tier 3: pod-per-session on your own k8s cluster
```

Tier 1 fits her laptop, since it runs locally with Docker or docker-compose. Tier 2 uses Modal Sandbox, and Tier 3 runs one pod per session on a Kubernetes cluster that she would operate herself. For the full narrative, she can walk through the notebook `07_Hosting_the_agent.ipynb`.